`CMA_GIT__ALLOWED_PUSH_REFS`, the environment variable for `git.allowed_push_refs`, governs which branches agents may push to on a self-hosted Claude Managed Agents server. Every entry lives under `refs/heads/`. Ending an entry with `/` permits all branches beneath it, while an entry with no trailing `/` permits only the branch it names. Two kinds of push are refused no matter what the list contains: one that deletes a branch, and one that changes anything other than a branch, such as a tag.